An Owner or Claude Ship admin who has many repositories may not see the one they want when adding it to Code Review in Claude Code. Before changing anything on the Claude GitHub App, they should search for the repository's name. The reason is that a long list is loaded only in part by the **Add a repository** dialog.